Claude Science, Claude's set of plugins and interactive viewers for analyzing data in a chat, may not keep data in memory through a period of inactivity. When a chat is idle, the data loaded in memory may be cleared. Claude can load that data again when the user continues the chat.